**Q: Can I lock developers to one claude.ai Project for Claude Code usage reports?**

Partly. Put `attributionProject` (Claude Code v2.1.305 or later) in managed settings, such as `managed-settings.json`:

```json
{
  "attributionProject": "4b1d7e2a-9c3f-4e8a-b6d1-2f5a7c9e0b13"
}
```

This stops developers from choosing a different Project through their own settings files or the `--settings` flag. A Project they pick with the `/project` command doesn't apply either once the key is in managed settings.

One route stays open. Developers can still set the `CLAUDE_CODE_ATTRIBUTION_PROJECT` environment variable before they start Claude Code, and a valid value there is sent ahead of any settings file. Usage by Project therefore remains self-reported, and Anthropic doesn't check that the work belongs to the Project named.